Screen reader mode in Claude Code replaces the visual terminal interface with plain, labeled lines that VoiceOver or NVDA reads in order. It is opt-in, and a running screen reader does not switch it on. Three methods enable it. The flag covers one session:

```bash
claude --ax-screen-reader
```

The environment variable covers sessions started from one Bash or Zsh shell:

```bash
export CLAUDE_AX_SCREEN_READER=1
```

Adding `"axScreenReader": true` to the user settings file covers every session on the machine. Claude Code ignores that key, and the variable under `env`, in a project's `.claude/settings.json` and `.claude/settings.local.json`.